One stored timing from the start of the project is the yardstick for every experiment on an insurance-claim letter drafter that uses the Claude API. Its developer divides each new result by that old number and pastes the figure into a table.

A measured latency search, which compares many changes on an eval, reports results another way. A pass runs a set of configurations over the same tasks, interleaved, and always includes the baseline, meaning the current setup. In the options table, each lever's result is its ratio to the baseline of that same pass, written with its interval. The developer therefore divides by the baseline that ran alongside the change and drops the stored number. Quality and cost per task come after the ratio, in the same cell of the column headed `Result: seconds, quality, cost`.